An invoice-extraction product asks Claude for output in a fixed format. Its developer notices that these requests can't be picked up from the middle of a long answer, and suspects a bug.

This is a rule of Resumable Messages, the Claude Messages API beta (header `resumption-2026-10-08`) that continues a stopped turn with a resumption token. Four kinds of request can pause only directly after a server tool call or result:

- requests to a model that can't continue an incomplete block
- requests with a strict tool
- requests with an output format
- some requests with `stop_sequences`

The invoice requests use an output format, so their only pause points come directly after a server tool call or result. The product needs handling for stops with no token, which show a `resumption` field of type `unavailable` in `stop_details`.